**Frontend plus backend in one cloud session, and the rules disappear**

Tomás is changing an API and the web client that calls it, so he starts one Claude Code cloud session with both repositories in an Anthropic-hosted environment. Each repository commits a `.claude/settings.json` with permission rules and hooks, yet neither set takes effect.

With several repositories in an Anthropic-hosted environment, the session starts above the clones instead of inside one of them. From each repository's `.claude/settings.json`, Claude Code then reads just two keys:

* `enabledPlugins`
* `extraKnownMarketplaces`

Permission rules, hooks, `env`, and every other key are skipped. Even though `extraKnownMarketplaces` is read, the marketplaces that a repository declares still aren't added in a cloud session.

To change a setting for this multi-repository session, Tomás sets an environment variable on the cloud environment. This two-key behavior describes Anthropic-hosted environments; a self-hosted environment has its own rules for which repository's settings apply.